# Worked example: from a Zoom audio callback to WAV and MP4

Suppose a headless bot built on the Zoom Meeting SDK for Linux has recorded a meeting into two files, `audio.pcm` and `video.yuv`, and a developer wants files that an ordinary player can open. The commands below come from the Linux Meeting SDK guide in the Zoom plugin for Claude.

**Where the audio came from.** The bot's subclass of `IZoomSDKAudioRawDataDelegate` wrote the mix of all participants to disk:

```cpp
void onMixedAudioRawDataReceived(AudioRawData* data) override {
    pcmFile.write((char*)data->GetBuffer(), data->GetBufferLen());
}
```

Had the developer wanted a single speaker, the other callback, `onOneWayAudioRawDataReceived(AudioRawData* data, uint32_t node_id)`, delivers audio from a specific participant.

**Why flags are required.** Raw PCM and raw YUV files have no headers, so ffplay and ffmpeg must be told the format on the command line.

**Listening first.**

```bash
ffplay -f s16le -ar 32000 -ac 1 audio.pcm
```

Here `-f s16le` declares signed 16-bit little-endian PCM, `-ar 32000` sets the sample rate (the guide states that Zoom uses 32kHz), and `-ac 1` selects mono. Stereo would take `-ac 2`.

**Saving as WAV.** The same three flags go before the input:

```bash
ffmpeg -f s16le -ar 32000 -ac 1 -i audio.pcm output.wav
```

**Merging with the video.** For one MP4, both raw files are passed to ffmpeg, and each input is preceded by its own format flags:

```bash
ffmpeg -video_size 640x360 -pixel_format yuv420p -f rawvideo -i video.yuv \
       -f s16le -ar 32000 -ac 1 -i audio.pcm \
       -c:v libx264 -c:a aac -shortest output.mp4
```

The result is `output.mp4`, with video encoded by `libx264` and audio by `aac`.